No output after posting a pull request review means that the post succeeded, so the posting command should not be run a second time. That warning closes `.claude/commands/review-pr.md`, the `review-pr` command in anthropics/claude-cookbooks, in these words to Claude: "Only run this command once - do not retry if there is no output, as that indicates success." The command it refers to is `gh pr review`, which the file says prints nothing when it works.